While reviewing Terraform output, a new site reliability engineer spots something that looks contradictory. One destination exports only metadata, yet it still shows a byte limit for prompts and responses. She wonders whether the number is a leftover error.

It is expected behavior. In the `anthropic_telemetry_destinations` data source of the Anthropic Terraform provider, a destination whose `traces.content_mode` is `metadata_only` keeps its `traces.max_content_bytes` value. That value is the most bytes of content (model prompts and responses, tool inputs and outputs) that one exported span can contain.

The stored limit applies once `content_mode` is `content`. From then on, the API shortens longer content to that size before delivering each span. She can read the number as the cap waiting for that mode.